**The known-skills table in `tres-request-skill-update`**

`tres-request-skill-update`, the feedback skill in the TRES Finance plugin for Claude Code, includes a "Known skills" table with 17 entries, each pairing a skill name with a short description. The skill lists itself among them as "This feedback skill". Below the table, a maintainer note says to update it when new skills are added to the plugin.